**We run one MCP server that anyone can use and another limited to approved clients. Do we need two different registration mechanisms?**

Not with OAuth Client ID Metadata Documents, according to SEP-991, the Model Context Protocol proposal created 2025-07-07. In this approach a client identifies itself with an HTTPS URL that points to a JSON document describing it, and each server sets its own trust criteria. The proposal presents this as a single mechanism that serves both open servers and servers that restrict which clients may connect. With the alternatives it considered, clients and servers would have to build one mechanism for the open case and a different one for the protected case.